**If I replay my last Claude API request to keep the prompt cache from expiring, won't I pay for a second answer?**

Not if you send it as a pre-warming request. Set `max_tokens` to 0 and the Messages API generates no output; the cache's lifetime is refreshed and the bill is little more than the cache read.

Three more details make it work:

- Remove `stream` if the original request set it.
- Leave the prefix identical, byte for byte.
- Send the original headers along with the body. If the first request used an `anthropic-beta` header and the replay omits it, the beta-gated fields in the body get rejected.

Some requests can't use `max_tokens: 0`, including those with structured outputs or a forced tool choice.